It is late on a Friday, and the on-call engineer at an online store hears that checkout started misbehaving after the afternoon release. She wants to know whether the newest pipeline finished cleanly and, if the release is at fault, to return to the earlier version quickly.

The CircleCI connector for Claude covers both steps within one conversation. A user can ask Claude to check the latest pipeline status for a project, and can also ask it to roll back a deployment, meaning revert what was released. She might first type "What's the latest pipeline status for the checkout project?" and then ask for a rollback. The connector, which runs as the CircleCI MCP Server, lists a `rollback_deploy_component` tool among its tools.